# Permissions for the AWS profile on an SSH host

The AWS profile that a Claude Desktop SSH remote session uses on the host should have access to Amazon Bedrock only. The Claude Code engine signs in with this profile, and the `aws` commands that Claude runs on the host use the same one. After limiting its permissions, the administrator protects the AWS files on the host. Signing in with a host's profile requires Claude Desktop 7.37095.0 or later and a Linux or macOS host.